**Q: Why does everyone fuss over which hosts an agent can reach? The worst case is that it reads a junk page, isn't it?**

The worst case is that your files leave the sandbox. In Claude Managed Agents (beta), a prompt injection, meaning instructions planted in text the agent reads, could use any host the sandbox can reach to copy files out of it. Every reachable host is therefore a possible exit.

Two rules follow for `allowed_hosts`, the list of hosts that a cloud environment with `limited` networking opens to the sandbox. First, list only hosts you operate or trust. Second, avoid `*.` wildcards and shared-hosting domains where anyone can publish content. If you can't say who controls a host, leave it off the list.